Beyond meetings, the main client and webinars (`inMeeting`, `inMainClient`, `inWebinar`), a Zoom App can run on five other surfaces, each with its own running context value in the Zoom Apps SDK. As the Zoom plugin's zoom-apps-sdk skill lists them, full-screen custom rendering through the Layers API reports `inImmersive`, and a virtual camera overlay in camera mode reports `inCamera`. Shared state in Collaborate mode appears as `inCollaborate`, a phone call app in Zoom Phone as `inPhone`, and the Team Chat sidebar as `inChat`.